"No more than a dollar and a quarter per résumé review" is the rule that a careers-site founder gave her Python developer. He already has an `agent` and an `environment` in Claude Managed Agents (beta, header `managed-agents-2026-04-01`) and needs to turn the rule into code.

The tool is a session budget, a hard spend ceiling measured at public list rates. In the Python SDK it goes in the `budget` argument at creation:

```python
session = client.beta.sessions.create(
    agent=agent.id,
    environment_id=environment.id,
    budget={
        "type": "limit",
        "max_list_cost": {"amount": "125", "currency": "USD"},
    },
)
print(session.id, session.budget.max_list_cost.amount)  # sesn_01... 125
```

The amount is a string of whole US cents, so `"125"` caps the session at $1.25. The last line reads the cap back from `session.budget.max_list_cost.amount`, which is handy for logging. Because the request in flight at the cap still completes, a review can finish slightly above $1.25.